**One control on our claude.ai Security posture page is Passed, and I know for a fact we never rolled that setting out. How can it pass?**

Check whether someone attested to it. An attestation is a person's recorded statement about a control, and it can produce a `passed` result. Security posture rates a control Passed when the control meets its recommended value, and also when an attestation of Completed (`completed`) or Accepted risk (`accepted_risk`) is in effect.

Accepted risk fits your description. It says that the control is not in place and that the organization accepts the risk. While it is in effect, an automatic or manual control counts as Passed even though nothing was implemented, so `passed` alone is not proof that a setting exists.